**When an organization's worktree hooks take precedence**

An organization that puts a `WorktreeCreate` or `WorktreeRemove` hook in its Claude Code managed settings keeps control of working copies: plugins a person installs cannot create, list, read or remove one in its hooks' place. An unreadable policy has the same result. Without either condition those plugins take part normally, except that a nameless `vcs.status` concerning a non-Git system is put first to everything past the user tier. The events covered are `vcs.isolate`, `vcs.list`, `vcs.status` and `vcs.release`, as handled by the sec-default mod.